Three or four bullets explain on page 1 what a quarter means for the investment case. Sample headers in the template address the beat and its driver, margins moving year over year in basis points (bps), guidance and its implication, and finally the rating and target:

```
■ **Maintaining [RATING] with [raised/unchanged] $XXX price target**
```

Every bullet pairs a bold ■ header like this one with a full explanatory paragraph. The earnings-analysis skill in Anthropic's anthropics/financial-services repository calls this part of its earnings update template Investment Impact.